**Q: Our code channel already shows a model, so its Claude Tag record can't be replaced and the `slch_` ID is safe, right?**

Not on that basis. The model that a code channel starts with doesn't count as a stored setting. In the Claude Tag API (beta, Claude Enterprise only), replacement can happen when someone sets a channel up again in claude.ai with read-only mode off, and only if two conditions both hold. First, the channel was set up with no settings, for example by Claude's first use, by adding Claude in Slack, or by a request without settings. Second, nobody has stored a setting or attached a Bundle since. A reply mode that a person chose in Slack doesn't count as stored either, even when a read returns it.